Discard and retry, a limited number of times: that is the handling for the uncommon case where Claude Opus 5.6 produces output that misses the schema set through strict tool use or structured outputs. Amazon Bedrock signals the case with an error. Elsewhere the signal can be a stop reason that is new to anyone arriving from Claude Sonnet 5, Claude Sonnet 5.5, or an Opus model between Claude Opus 4.1 and Claude Opus 5.5. Install the latest version of the SDK, then add a branch for `schema_enforcement_failed`.